**Q: I saw something called Draup for Sales in the Claude marketplace. What is it?**

Draup for Sales is a plugin listed in the Claude marketplace at claude.com/marketplace/plugins/draup-for-sales. It provides account intelligence for B2B sellers, meaning research about the companies that a business-to-business sales team sells to. Its listing names six areas of coverage for any company: priorities, buyers, signals, tech stack, deals and hiring. The information comes from Draup's proprietary data. The listing sums it up this way: "Account intelligence for B2B sellers: priorities, buyers, signals, tech stack, deals and hiring for any company, from Draup's proprietary data." The listing page has an "Add to Claude" link.